**Isn't HIPAA readiness just ZDR under another name, with everything deleted right away?**

The two work differently. Legacy zero data retention (Legacy ZDR) is about storage: Anthropic doesn't keep prompts or responses at rest after the API response is returned, except to comply with law or combat misuse. HIPAA readiness on the Claude API doesn't require immediate deletion. It applies a broader set of privacy and security safeguards than ZDR: encryption, access controls, and audit logging that protect protected health information (PHI) throughout its lifecycle.

An organization that handles PHI should use HIPAA readiness, which needs a signed Business Associate Agreement (BAA) and a HIPAA-enabled organization, and it does not also need ZDR. Anthropic's feature eligibility table shows which features each arrangement covers.